**Safety checks in the Agent Proxy CA script**

The CA script for Claude Code's self-hosted Agent Proxy (public beta), which generates the proxy's certificate authorities and listener certificate, exits early in three notable cases. It stops when `PROXY_SAN` still contains its placeholder, when `/etc/agent-proxy` (the `DEST` folder) already contains `interception-ca.pem` or `tls.crt`, and when another account owns or can write that folder. Renewing the listener certificate, or giving it a different address, is done by replacing the serving CA.

```bash
case $PROXY_SAN in *'<'*) echo 'Set PROXY_SAN first' >&2; exit 1 ;; esac
if [ -e "$DEST/interception-ca.pem" ] || [ -e "$DEST/tls.crt" ]; then
  echo "$DEST already holds certificates" >&2; exit 1
fi
if [ ! -O "$DEST" ] || [ -n "$(find "$DEST" -prune \( -perm -020 -o -perm -002 \))" ]; then
  echo "Another account owns or can write $DEST" >&2; exit 1
fi
```